One part of a bird-identification app's Claude integration stopped working in the afternoon, although no code had shipped. The only change that day came from an administrator, who had switched off review by Anthropic's staff for the app's Claude Platform workspace.

The broken part is App Attest, and the setting explains it. App Attest doesn't work in a workspace with Anthropic Human Review off. Anthropic Human Review is the process in which a small, specialized team at Anthropic can review what automated safety monitoring finds.

The app needs a workspace with Anthropic Human Review on. An Organization Admin configures the setting on the Data retention page (platform.claude.com/data-controls/retention), and a change can take up to 2 hours to apply. A workspace that uses Enterprise Frontier Safeguards won't serve, because such workspaces always have Anthropic Human Review off.